The worker was the first suspect when a language school's vocabulary coach froze mid-lesson. The coach keeps notes on each learner between lessons, and it runs on self-hosted Claude Managed Agents. Its developer confirmed that a worker, the process that runs tools such as `bash`, was polling the session's environment, yet the session still didn't move.

A missing worker is one cause of a stalled session, and there is a second. A session also stalls when its memory stores fail to mount. Because this coach relies on a memory store for its notes, the mount is the next place to look.

So a stall calls for two checks: whether a worker is polling the environment, and whether the session's memory stores mounted. When the first check passes, the developer turns to the mount failure.